Test fixtures come first for a developer at a ticketing company, who is writing a connector that lists the Claude sessions staff run on their own machines and wants a realistic request and reply to mock. The Compliance API's local session list, for Claude Enterprise organizations, is a GET with the Compliance Access Key in `x-api-key` and URL-encoded query parameters:

```bash
curl --fail-with-body -sS -G \
  "https://api.anthropic.com/v1/compliance/apps/sessions/local" \
  -H "x-api-key: $ANTHROPIC_COMPLIANCE_ACCESS_KEY" \
  -H "anthropic-version: 2026-10-21" \
  --data-urlencode "created_at.gte=2026-07-01T00:00:00Z" \
  --data-urlencode "limit=100"
```

The reply holds a `data` array and a `next_page` token:

```json
{
  "data": [
    {
      "type": "compliance_local_session",
      "id": "clls_01HyLqMnOpQrStUvWxYzAbCd",
      "organization_uuid": "9a1e0000-0000-0000-0000-000000000000",
      "workspace_id": null,
      "user": {
        "id": "user_01HqRsTuVwXyZaBcDeFgHiJk",
        "email_address": null
      },
      "product_surface": "claude_code",
      "created_at": "2026-07-08T09:15:43Z",
      "updated_at": "2026-07-08T09:52:10Z",
      "tags": {}
    }
  ],
  "next_page": "page_AAEfQx7mPdLkq9Rt2VwHbZk"
}
```

Good fixtures cover both nullable fields, `workspace_id` and `user.email_address`, with and without values. They should also include a populated `tags` object such as `{"cost_code": "CC-4410"}`.